**Postmortem of a hypothetical Agent Skill conflict in a Claude API deployment**

**Summary.** An engineering group added an incident-response Agent Skill (a directory of instructions that Claude selects by its name and description) to its Claude API requests. Soon afterward, requests that used to activate the group's deployment-workflow Skill began activating the new one.

**Cause.** The new description was too broad, so it took triggers away from an existing Skill. This is the typical coexistence failure. Coexistence is the evaluation dimension that asks whether adding one Skill degrades the others.

**Why testing missed it.** The author ran the evaluation suite with the new Skill alone. Pre-production testing calls for two runs: one in isolation and one alongside the Skills already in use. The approver should have confirmed triggering accuracy, output quality, and the absence of regressions across the whole active set.

**Contributing factor.** The group had been adding Skills without measuring recall accuracy, meaning how reliably the right Skill gets selected. Every Skill's name and description competes for attention in the system prompt, and with too many active, Claude might fail to select the right one or overlook relevant ones entirely.

**Actions.**

* Narrow the incident-response description, or consolidate the two Skills if they really overlap. Those are the two responses to a coexistence conflict.
* If trigger accuracy declines on either Skill later, revise its description or instructions.
* If failures persist across several updates, deprecate the Skill.
* Measure recall accuracy with the evaluation suite at each addition, and stop adding Skills once performance degrades.